`./scripts/format` and `./scripts/lint` are the formatting and linting scripts of anthropics/anthropic-sdk-csharp, the GitHub repository for the Anthropic SDK for C#. The first one formats the code and the second one lints it. CONTRIBUTING.md shows both in a single block under the heading "Formatting and linting":

```sh
$ ./scripts/format
$ ./scripts/lint
```